The `investigation-query` skill in the `employment-legal` plugin of Anthropic's claude-for-legal repository delegates its working method to another skill. Its first instruction tells Claude to load the `internal-investigation` reference skill and run Mode 3 (Query). That reference skill holds the detailed log-query process, the citation rules and the gap-flagging templates, and `investigation-query` says to load it before doing substantive work on a question about the investigation log.